A warehouse developer named Ravi wrote a script that reads shipping labels with Claude. To get the result, he always grabs the first item in the reply and prints its text. A colleague reviewing the code asks whether the first item is guaranteed to be the transcription.

It is not. A response from `client.messages.create` in the Anthropic Python SDK has a `content` list of blocks, each with a `type`, and the list may begin with a thinking block instead of a text block. Text should therefore be selected by type, not by position. The Claude Cookbook transcription notebook, which runs on `claude-opus-5-5`, uses this helper:

```python
def get_response_text(response):
    return "".join(block.text for block in response.content if block.type == "text")
```

It keeps the blocks whose `type` is `"text"` and joins their `text` values into one string. Ravi replaces his first-item lookup with `print(get_response_text(response))`.